**Mythos Preview with compaction: where does it run?**

*We're evaluating Claude Mythos Preview for long tasks. Is compaction offered, and what else could we compare it against on the same platform?*

Claude Mythos Preview is listed for compaction (automatic summarizing of older context) only on the Claude API. There, compaction is in beta for both the Messages API and Managed Agents with these models:

- **Mythos:** Claude Mythos 5.2, 5.1, 5 and Mythos Preview
- **Fable:** Claude Fable 5.2, 5.1 and 5
- **Opus:** Claude Opus 5.6, 5.5, 5, 4.8, 4.7 and 4.6
- **Sonnet:** Claude Sonnet 5.6, 5.5, 5 and 4.6
- **Haiku:** Claude Haiku 5.5

Managed Agents adds Claude Haiku 4.5, which the Messages API list omits. Any model above works for a side-by-side comparison on the Claude API.